**Q: Old on-prem ERP here. Can Claude query the database?**

Only through a read-only view or a replica. That is Tier 4 of the access ladder in the Claude for Manufacturing plugin's custom-connector skill. It is often the only path for on-prem legacy systems, and sometimes better than the API because it exposes history the API doesn't. Work never runs against the live production database directly, and never without the customer's database administrator (DBA) signing off, because a badly scoped query against a production ERP database "is a plant outage, not a bug." The DBA creates the view, and schema-wide access is not requested.